Leo, an account executive with a Mac, already has Claude reading his email and CRM. His meeting jottings are in Apple Notes, though, and he keeps pasting them into the chat. He also switches to Messages whenever he needs to tell someone he is late.

Two kinds of link are involved. Connectors join Claude to tools like email, docs and a CRM, and they are available wherever he uses Claude. Extensions are an addition that the Claude desktop app offers, and on a Mac they include Apple Notes and Messages. Leo adds them from Extensions in the desktop app.

Once they are added, he can ask things like "Pull my notes on the Rivera account into a summary I can send," "Turn the action items from this thread into a new Apple note," or "Text Sam that I'm running ten minutes late."